**`autoMode` in Claude Code**

`autoMode` is a Claude Code setting that adds your own rules to what the auto mode classifier blocks and allows. Its typical use is telling the classifier which repos, buckets and domains your organization trusts. With that information, the classifier stops blocking routine internal operations. The key goes in user or managed settings, and its rules are written as prose.